A travel agency connects its rebooking agent to two suppliers' MCP servers. Each supplier asks for a value that identifies the agency. The developer finds a URL in an API response, pastes it into a browser, sees that it won't open, and suspects a mistake.

Nothing is wrong. With workload authorization grants (WAG), the by-request Claude Managed Agents beta on the Claude API for agents authenticating as themselves, creating a `wag` credential returns an `issuer` in the `auth` object:

```json
{
  "type": "wag",
  "mcp_server_url": "https://mcp.example.com/mcp",
  "aud_tenant": null,
  "scope": "tickets:read",
  "issuer": "https://identity.anthropic.com/issuers/iss_abcdefghijklmnopqrstuv"
}
```

That URL names the organization in every grant, the short-lived JWT that Anthropic signs. It isn't a page for browsers. Every `wag` credential in the organization has the same issuer, so she registers the identical value with both suppliers' authorization servers.